# Design Note: Feeding Production Logs to Claude

This note covers the input side of an automated debugging workflow, a daily GitHub Action in which Claude reads production errors and tries to repair them.

## Log source and window

The workflow uses the AWS CLI to pull CloudWatch logs for the last 24 hours. In effect, each run asks CloudWatch which errors have occurred over that period and receives a list of errors in return. Because of this dependency, the workflow must be configured with appropriate AWS permissions for CloudWatch access.

## From raw logs to unique errors

Claude analyzes the fetched logs, removes duplicates, and identifies the unique errors. It then attempts to fix each one by modifying the appropriate code. The list of unique errors therefore determines the work that Claude takes on during the fix stage.

## Controlling volume

The logs passed to Claude have to fit within its context window, the amount of content it can work with at once. Two design measures belong in the workflow:

| Measure | Purpose |
|---|---|
| A reasonable limit on the number of errors processed | Keeps the run within context windows |
| Logic that deduplicates similar errors | Keeps repeated versions of an error from being handled separately |

Choose the limit as part of setting up the workflow, and include the deduplication logic from the start.

## Timing

The Action runs automatically each day, which matches the 24-hour log window. Off-peak hours are worth considering when deciding what time of day it starts.